To stop Zoom from closing an idle WebSocket, a Node.js client can send a ping every 30 seconds and skip it whenever the socket is not open:

```javascript
setInterval(() => {
  if (ws.readyState === WebSocket.OPEN) {
    ws.ping();
  }
}, 30000);
```

The variable `ws` holds the WebSocket connected to Zoom, and the `readyState` check limits pings to an open connection. This is the keep-alive code given by the `setup-zoom-websockets` skill, which belongs to the Zoom plugin in the `anthropics/knowledge-work-plugins` repository.